The Q4 FY23 sample output in the Claude Cookbook recipe "Using Haiku as a sub-agent" (March 13, 2024) shows what a Claude Haiku 5.5 sub-agent returned after reading page images of Apple's financial statements. It produced Markdown tables for total net sales ($89,498 million against $90,146 million a year earlier), net sales by category such as iPhone, Mac and iPad, and products versus services. For the filing or release date, it wrote that this was not explicitly stated in the provided pages.